A curious backend developer opens `~/.claude/remote-settings.json` on her laptop and finds a malformed `cleanupPeriodDays` value. She asks her administrator whether Claude Code will act on it at the next start.

It won't. The file is the cache for server-managed settings, the configuration that Teams and Enterprise Owners deliver from the claude.ai console. A startup that runs on this cache treats invalid entries the same way as the fetch that wrote it:

- Entries that failed validation stay dropped.
- Keys that fail closed, meaning those that fall back to a stricter value when invalid, keep their stricter values.
- An invalid `cleanupPeriodDays` or `desktopSessionCleanupPeriodDays` value stays in the cached copy and is never applied.

Her finding matches the third rule: these two retention keys remain visible in the file even when invalid. Handling of invalid entries in delivered settings requires Claude Code v2.1.169 or later.